Programmatic tool calling is a Claude Platform feature that lets Claude make several tool calls from code. The intermediate output is handled in that code, and only the filtered result enters the context. It is one of the input-trimming levers for reducing the cost of agent requests to the Claude API. Its documentation reports 24% fewer input tokens on agentic search benchmarks, along with a higher score.